Wren, a QA lead, merged her team's new approval rules this morning in their watch-only setting. She now wants visible proof that they are running, and rereading the merged pull request hasn't settled the question.

The rules are a Claude Approvals policy file, `.claude/approvals.yml`, containing `mode: observe`. Claude Approvals is a check on GitHub pull requests that reports who still has to approve, and the way to see it is a second pull request. Wren opens another pull request into the default branch and makes sure that it is not a draft.

A **Claude Approvals** check appears with a title that starts with **(observe mode)**. In that mode the check shows what the policy would decide and normally counts as passing. Wren can compare such titles with what her reviewers decide, and enforce the policy once they match.